**related-skills-surfacer: the end-of-task check for other plugins**

According to the related-skills-surfacer skill in the legal-builder-hub plugin of Anthropic's claude-for-legal repository, other plugins can include a light check when a task ends. The check tells the user that a community skill might help, names it, gives a one-line description and asks whether to look at it. The wording it offers is:

> "The legal-builder-hub found a community skill that might help with this kind of thing: [name] — [one-line]. Want to take a look?"